**Q: The advisor strategy in the Code with Claude session "Getting more out of Claude Platform" is one of the context-trimming techniques, correct?**

No, the session gives it a different purpose. In "Getting more out of Claude Platform," Anthropic presents the advisor strategy as a cost-effective way to boost intelligence. The description's wording is to "use the advisor strategy for a cost-effective intelligence boost." The techniques that this Code with Claude session offers for keeping context lean in long-running agents are tool search, programmatic tool calling and compaction. Like those topics, the advisor strategy is covered through live demos.